**Q: Messages API returns 400 on customer-billed requests that use code execution. Why?**

Billable code execution features can't be combined with charging a customer. Linked billing, a beta feature of Claude Platform OAuth, lets a request be billed to a customer's own Claude organization, and the Messages API (`/v1/messages`) supports that with this exception. When a request both bills a customer and uses a billable code execution feature, the Claude API refuses it with a 400.

The fix is to change who pays. Send those requests as ones that your organization pays for, by setting `bill_to` to `self` or leaving out `billing_policy`.